# Briefing: Where to Find Zoom Probe SDK Material

**Subject.** The `probe-sdk` skill belongs to the partner-built Zoom plugin for Claude. It lives in Anthropic's knowledge-work-plugins repository on GitHub, at `partner-built/zoom-plugin/skills/probe-sdk/SKILL.md`, and serves as background reference for the Zoom Probe SDK, which handles preflight diagnostics on user devices and networks ahead of meeting or session workflows.

**External references.** The skill cites two official documentation addresses for the Probe SDK:

- https://developers.zoom.us/docs/probe-sdk/
- https://marketplacefront.zoom.us/sdk/probe/index.html

Its reference sample is hosted on GitHub as `zoom/probesdk-web`.

**Operations.** `RUNBOOK.md`, shipped with the skill, holds a 5-minute preflight and debugging checklist.

**Configuration.** The file `references/environment-variables.md` covers the `.env` keys, which are optional, and explains how to source their values.

**Reading order.** The skill's quick links list twelve files under "Start here". The list opens with `probe-sdk.md`, `concepts/architecture-and-lifecycle.md` and `scenarios/high-level-scenarios.md`, then gives two example files, `examples/diagnostic-page-pattern.md` and `examples/comprehensive-network-pattern.md`. Five files in the `references` folder follow, with the environment variables file in seventh position overall. The list ends with `troubleshooting/common-issues.md` and the runbook.